**Q: My Claude agent misses buttons on my high-resolution monitor. I figured more pixels would help it, so what's going wrong?**

The likely culprit is a scale mismatch. Anthropic's May 2026 computer use guide, written for the Claude 4.6 family (Opus 4.6, Sonnet 4.6, Haiku 4.5) and Opus 4.7, says the primary cause of click inaccuracy at high resolutions is that the coordinate space you specified doesn't match the image the model perceives. Screenshots over the API's size limits get downscaled internally, so predicted clicks land on a display scale different from what the model is seeing. Anthropic reports that it consistently observed significant accuracy degradation when images exceeded the limits. It says that always downscaling to fit them before sending is worth more than almost any other optimization.